**If patient information ends up in our Claude API prompts, which data handling arrangement do we pick? Do we stack two of them?**

Pick HIPAA readiness, and you can stop there. It is the arrangement meant for organizations that handle protected health information (PHI), meaning individually identifiable health information, on the Claude API. Zero data retention (ZDR), under which Anthropic does not store prompts or responses at rest after the response is returned except to comply with law or combat misuse, is not needed on top of it.

HIPAA readiness has its own conditions: a signed Business Associate Agreement (BAA), a HIPAA-enabled organization, and use of supported API features only. Anthropic's feature eligibility table shows which features qualify.